A catering company's kitchen tablet has no place to show chat. Each spoken command must trigger `get_order_info`, `send_email` or `create_invoice`, and a separate "notify client" button must always send mail. The app runs Claude Opus 5 on the Claude Messages API.

Both needs are covered by forcing a call with `tool_choice`. For spoken commands, where Claude picks the tool but can't answer without one, the Python request passes:

```python
tool_choice={"type": "any"}
```

For the button, naming the tool also excludes the other two:

```python
tool_choice={"type": "tool", "name": "send_email"}
```

A forced response begins with the `tool_use` block and has no explanation first. Forcing works with adaptive thinking but errors with manual extended thinking. Check the model before upgrading: both types return a 400 error on Claude Fable 5.2 and 5.1, Claude Mythos 5.2 and 5.1, Claude Opus 5.6 and 5.5, and Claude Sonnet 5.6 and 5.5.